**`previous_access_mode` compared with `access_mode`**

`previous_access_mode` and `access_mode` are the fields to compare in a `github_access_changes` item when a Claude Tag Bundle change added or removed an `owner/*` entry. For that kind of change, the item names no repositories as having gained or lost write access. In both fields, the value `all` represents `owner/*`. The item belongs to the Activity Feed event `ccr_agent_proxy_profile_updated`. The Claude Tag API is in beta and available only to Claude Enterprise organizations.